**Where do I find the AWS issuer URL for Claude API federation?**

*The Claude Console wants an issuer URL for AWS. Isn't there one global STS address that everybody pastes in?*

There isn't a shared one. The STS issuer URL for Workload Identity Federation (WIF) with the Claude API is unique to your AWS account, and it takes the form `https://<uuid>.tokens.sts.global.api.aws`. Enable outbound web identity federation for the account first. After that, the AWS console's **IAM > Account settings** page shows the value in a field called **Get Token Issuer URL**. Copy it from there to register it as your federation issuer with Anthropic. To look it up with Python and boto3 instead, run:

```bash
python3 -c "import boto3; print(boto3.client('iam').get_outbound_web_identity_federation_info())"
```